**Test plan: negative cases for a client that sets Managed Agents budgets**

Scope: a wrapper library that creates and updates Claude Managed Agents sessions with a `budget`, a hard cap on the session's list cost (consumption at public list rates).

**Setup.** Send the `managed-agents-2026-04-01` beta header. Session budgets are in beta for all models on the Claude API, Claude Platform on AWS and Claude Models on Google Cloud (Anthropic managed), so the suite can target any of the three.

**Group A: malformed values.** Each case alters `max_list_cost` and expects status 400.

| Case | Input |
| --- | --- |
| A1 | `"amount": "25.00"` (decimal; cents must be a whole number) |
| A2 | `"amount": "0"` |
| A3 | A negative amount |
| A4 | A `currency` other than `USD` |

**Group B: cap too low.** Update a session with a cap equal to or below what it has consumed. Expect 400 with `budget.max_list_cost must be greater than the session's consumed list cost`.

**Group C: unpriced models.** Create a budgeted session in which a model with no public list price appears in one position at a time: on the session's agent, on an agent in the `predefined_agents` list of `subagents`, on one in the `predefined_agents` list of `workflows`, and on the advisor in the multiagent configuration. Expect 400 each time, with a message that no list price is available for the model.

**Group D: events at the cap.** Let a session reach its budget, then send `user.message`. Expect 400, and assert that the error names the accepted settle events, the events that finish work already under way. As a positive control, `user.interrupt` should be accepted.